**`group_by[]` on Get Plugin Usage**

`group_by[]` breaks out the results of the Claude API endpoint `GET /v1/organizations/analytics/plugins` by dimension. It supports `product`, `rbac_group_id` and `user_id`, holds at most 100 entries, and returns 400 for an unsupported dimension. Each grouped row carries the requested dimension values as additional fields. Pagination works as it does for ungrouped responses, through `next_page`.

```
GET /v1/organizations/analytics/plugins?date=2026-03-02&group_by[]=user_id
```